**Granting your Linux user access to virtualization for Cowork**

Access to `/dev/kvm` for the Claude desktop app on Linux (beta) comes from membership in the `kvm` group, which this command grants to the current user:

```bash
sudo usermod -aG kvm $USER
```

Logging out and back in must follow. Some desktop environments give the logged-in user `/dev/kvm` without the group, but `/dev/vhost-vsock` stays limited to group members and is required too, so join regardless. This is the fix when Cowork, the app's feature for longer agentic work, reports "Claude doesn't have permission to use virtualization (/dev/kvm)".